**An ID from code, a credential from the Console**

This Python call yields an environment ID for Claude Managed Agents self-hosted sandboxes (beta), but no credential for the worker that will serve its queue:

```python
environment = client.beta.environments.create(
    name="self-hosted", config={"type": "self_hosted"}
)
print(environment.id)
```

Selecting **Self-hosted** under **Hosting** on the Claude Console's Environments page is the other way to create it. However the environment was made, the worker's credential is available only by opening it in the Console and clicking **Generate environment key**. The result is the environment key (`sk-ant-oat01-...`), which is unusable if you access Managed Agents through a cloud platform.